**Building a "Load more" button over our Message Batches, using async Python. How do I check for another page and fetch it only on demand?**

Use the three methods on the page object that a list method returns in the Anthropic Python SDK. `.has_next_page()` tells you whether another page exists. `.next_page_info()` gives the details that will be used to fetch it. `.get_next_page()` fetches it.

Inside an async function, where `client` is an `AsyncAnthropic` instance:

```python
first_page = await client.messages.batches.list(limit=20)

if first_page.has_next_page():
    print(first_page.next_page_info())
    next_page = await first_page.get_next_page()
    print(len(next_page.data))
```

The list call and `.get_next_page()` are awaited, while the other two methods are called directly. For non-async usage, remove `await`. These methods give more granular control over Claude API pagination than a loop over all pages.